# Design Note: A Credential Inventory Table for a Claude Tag Bundle

**Goal.** Show an administrator a table of the credentials that one Claude Tag Bundle holds.

**Data source.** The table is filled from List Bundle Credentials, a beta organization endpoint of the Claude API at `GET /v1/organizations/claude_tag/bundles/{bundle_id}/credentials`. The request in curl form, with the Bundle's `capp_` identifier in `BUNDLE_ID`, is:

```bash
curl https://api.anthropic.com/v1/organizations/claude_tag/bundles/$BUNDLE_ID/credentials \
    -H 'anthropic-version: 2026-10-21' \
    -H 'anthropic-beta: experimental-claude-tag-2026-10-21' \
    -H "Authorization: Bearer $ANTHROPIC_API_KEY"
```

**Available columns.** In the endpoint's example response, a credential carries `id`, `allowed_hosts`, `auth`, `bundle_id`, `created_at`, `display_name`, `last_used_at`, `path_prefixes`, `read_only`, `type` and `updated_at`. The sample values suggest how to render several of them:

| Field | Example value | Rendering choice |
|---|---|---|
| `id` | begins with `apc_` | row key |
| `type` | `"bundle_credential"` | hidden |
| `allowed_hosts` | `["api.example.com"]` | joined list |
| `path_prefixes` | `["/api/v1/"]` | joined list |
| `read_only` | `false` | yes or no |
| `last_used_at` | `null` | blank cell when null |

The `display_name` field serves as the visible label for each row. The two identifier prefixes in the example are easy to confuse: `apc_` appears on the credential's `id`, and `capp_` appears on its `bundle_id`.

**Row order.** The endpoint sorts by `created_at` with the newest credential first, so the table keeps the order it receives.

**Out of scope.** A "reveal secret" column cannot be built on this endpoint, because List Bundle Credentials returns no secret.